To judge whether a score change between two versions of a Claude-powered app can be told apart from noise, take the baseline eval run with its real number of repetitions per case. Compute the confidence interval for a paired difference at that size, cases (n) times reps (R), and keep its half-width. That half-width is what eval hill-climbing, the loop of editing the app and re-scoring it on fixed cases, calls the noise floor.